**`!= "tool_use"` is too coarse a test for production**

The check `response.stop_reason != "tool_use"` ends a Claude API tool loop on any reply that isn't asking for a tool (Python SDK):

```python
if response.stop_reason != "tool_use":
    break
```

It treats every other stop reason alike, including `max_tokens`. Production code should handle those other reasons. It also needs a limit on the number of requests in one turn, since a `while True` loop with only this exit keeps sending requests for as long as tool calls arrive.